`max_retries` sets the number of automatic retries the Anthropic SDK makes after a Claude fast mode (`speed: "fast"`) request gets a `429` error. The default is up to two. In Python:

```python
client.with_options(max_retries=4).messages.create(
    model="claude-opus-5-5",
    max_tokens=1024,
    speed="fast",
    messages=[{"role": "user", "content": "Hello"}],
)
```

Other languages spell the option differently: `maxRetries` in TypeScript and PHP, `.maxRetries()` in Java, `MaxRetries` in C#, `option.WithMaxRetries()` in Go, and `.max_retries()` in Rust.